An academic support advisor at a law school is writing a handout and needs to list what students can ask the planning command to do. The command is `/law-student:study-plan`, a skill in the law-student plugin of Anthropic's claude-for-legal repository, and it has four modes, each chosen with a flag:

```
/law-student:study-plan --build
/law-student:study-plan --update
/law-student:study-plan --status
/law-student:study-plan --cram
```

`--build` is the default and creates a fresh plan. `--update` re-reads the session history and adjusts the plan. `--status` reports what is coming up and how scores are trending. `--cram` forces cram mode, which prioritizes high-yield topics over full coverage. The advisor can add one detail from the skill's routing: `--build` is the default when no plan exists, and `--update` becomes the default once a plan does exist.